**Naming the project and location when creating a Workspace on Google Cloud (Anthropic managed)**

When a Workspace is created through the Claude API on Google Cloud (Anthropic managed), the URL path states which Google Cloud project and which location the request addresses. In the Create Workspace curl example, the location is the literal value `global`, written as `locations/global`. The project is not typed in by hand but read from the shell environment:

```
/v1/projects/$ANTHROPIC_GOOGLE_CLOUD_PROJECT/locations/global/claudeOrganization/invoke/v1/organizations/workspaces
```

This path follows the host `claude.googleapis.com`, and the variable that holds the project is named `ANTHROPIC_GOOGLE_CLOUD_PROJECT`.